A help desk lead at an insurance broker dreads any new tool that comes with another password, or with a secret key that someone must paste onto each laptop and replace later. He asks how staff would log in to the AI app the company is considering.

With Claude Desktop on AWS, Google Cloud, or Microsoft Foundry, employees use the same work account they use for everything else. Anthropic's June 22, 2026 announcement names the options: IAM Identity Center, Workforce Identity Federation, Microsoft Entra ID, or any OIDC (OpenID Connect) provider like Okta.

Since sign-in is per user, through single sign-on, there are no shared keys to rotate and no cloud credentials on end-user machines. If the broker already uses Okta, its employees sign in to Claude Desktop with those accounts.